The Three.js 3D Viewer plugin for Claude is a demo interactive viewer that both produces 3D content and shows it. According to its Claude marketplace listing, it "generates and displays 3D scenes, models, and animations directly in the conversation." Three kinds of output are named there, scenes, models and animations, and the conversation itself is where they appear.